"Photo upload: done," reads the note that a coding agent left for a secondhand-furniture marketplace. The developer opens the app, picks an image and gets a blank screen. The code exists, but nobody ran it from start to finish, and the next session has already moved on to search and messaging together.

The agent keeps its notes with Claude's memory tool, which persists files between sessions. That tool's multisession development pattern has a key principle covering this failure. The agent works on one feature at a time, and it marks a feature complete only after end-to-end verification confirms that it works. Having written the code does not count.

Applied here, photo upload stays open until an image actually goes through the whole flow, and search waits. That keeps the progress log, the file recording what is done and what comes next, accurate from session to session.